**A plugin installs cleanly but its skills are missing**

When a Claude Code plugin appears error-free under **Installed** but typing `/` doesn't offer its skills, check where the `skills/` directory sits. One placed inside `.claude-plugin/` is never scanned, because only the manifest belongs there. Both `skills/` and `commands/` must be at the plugin root:

```text
my-plugin/
  .claude-plugin/plugin.json
  skills/
  commands/
```

After relocating them, run `/reload-plugins`. Typing `/` then offers the skills, and they also show in the plugin's details pane in `/plugin`.